The layout of a streamed text reply from the Claude Messages API is nested: the message opens, a content block opens, text is delivered, the block closes, message-level details follow, and the message ends. A hand-written parser can identify each Server-Sent Event from either of its lines, since the name on the `event:` line matches the `type` in the JSON on the `data:` line. Those six stages carry these names, in order:

```
message_start
content_block_start
content_block_delta
content_block_stop
message_delta
message_stop
```